Retryable errors in the Anthropic C# SDK are the failures that make the client send a Claude API request again. By HTTP status, they are 408 Request Timeout, 409 Conflict, 429 Too Many Requests and 5xx server errors. Connection errors and timeouts are retried too. One response header takes priority over the status list: when `x-should-retry` is present with the value `true` or `false`, the SDK follows it instead of the status code.